Halfway through a moving company's provisioning routine, a person selects the new agent's identifier with the mouse and pastes it into the next command. The developer wants the script to carry that value forward unattended.

Two global flags of the `ant` CLI cover this. `--transform` reshapes the Claude API response with a GJSON path expression, so `--transform id` selects one field. `--raw-output` prints a string result without its JSON quotes, ready for a shell variable. For the beta agents resource:

```bash
AGENT_ID=$(ant beta:agents create \
  --name "My Agent" \
  --model '{id: claude-opus-5-6}' \
  --transform id --raw-output)
```

Later lines can then pass `"$AGENT_ID"`, for example to `ant beta:agents retrieve --agent-id`. If a transform matches nothing in the response body, the command prints nothing to stdout and exits with code 1, but the resource has still been created because the request was already sent.